A backend engineer is writing a Linux program in C++ that joins Zoom meetings and needs the sound saved to disk as plain samples. She wants to know which callback delivers it and in what format.

The Raw Recording guide in the Zoom plugin, a partner-built Claude plugin in Anthropic's knowledge-work-plugins repository, has her subclass `IZoomSDKAudioRawDataDelegate` from the Zoom SDK and override `onMixedAudioRawDataReceived`. Each call passes an `AudioRawData` pointer; `GetBuffer()` gives the bytes and `GetBufferLen()` their length. The guide describes the audio as 16-bit PCM (uncompressed samples), at 16kHz or 32kHz, mono. Its example appends every chunk to one file:

```cpp
class AudioRawDataDelegate : public IZoomSDKAudioRawDataDelegate {
public:
    void onMixedAudioRawDataReceived(AudioRawData *data) override {
        // Format: 16-bit PCM, 16kHz or 32kHz, mono
        std::ofstream file("meeting.pcm", std::ios::binary | std::ios::app);
        file.write(data->GetBuffer(), data->GetBufferLen());
    }
};
```